**Q: If Claude and I already built a math lesson earlier in the chat, the `k12-lesson-differentiation` skill shouldn't ask me to share it again, right?**

Right. The math reference for that skill, in Anthropic's k12-teacher-skills repository, calls this Scenario A: a lesson produced or discussed earlier in the conversation is to be used directly, without re-asking the teacher. It defines four scenarios in all. Scenario B is an uploaded lesson, and Scenario B2 is a lesson linked by URL. Scenario C applies when no lesson is present, and there Claude is told to ask before proceeding: "Happy to differentiate. Do you have a specific lesson in mind? You can paste it, share a file, or tell me the grade + topic + standard and I'll work from that."